**No hand-typed numbers on results pages**

Every figure on an extra results page for a hillclimb (round-by-round improvement against an eval set, in the `claude-api` skill) is calculated from the run's files, and entering one by hand is ruled out. Before building the page, run the report builder that produces `report.html`. After that, the page's script derives its values from disk: split and best from `_state.json`, and the rest from `results.jsonl`, `errors.jsonl` and `vN/change.*`.